Months ago, Tomás gave a deployment bot admin rights in a staging workspace to get a migration finished. He now wants to lower them, and his draft script removes the bot and then adds it back.

The removal step is unnecessary. With the Claude API's beta Add Workspace To Service Account method, if the service account is already an explicit member of the workspace, its `workspace_role` is replaced with the value in the request. He sends `POST /v1/organizations/service_accounts/{service_account_id}/workspaces` with an `org:admin` OAuth access token and this body, using the staging workspace's ID:

```json
{
  "workspace_id": "workspace_id",
  "workspace_role": "workspace_developer"
}
```

The replacement also works upward: repeating the call with `workspace_admin` would overwrite the lower role, so any script that reruns this request must send the role that is really intended.